Agent Proxy changes the requests that a cloud connection covers in Claude Tag's federated agent access, whether the connection is an AWS role or a Google Cloud identity. It replaces the request's `Authorization` header with the connection's credential, and it also rewrites some paths. Both changes stop some requests and tools from working. This is current behavior and may change.